**Which Console page launches the Enterprise Frontier Safeguards application for cloud-hosted setups like AWS or Google Cloud?**

For Claude Platform on AWS and Claude Models on Google Cloud (Anthropic managed), use the Grants or Programs page at https://platform.claude.com/settings/grants. On those two platforms you can sign in to the Verification Portal only from the Console.

1. Click **Open Verification Portal** on that page.
2. Sign in, then click **Apply** on the **Enterprise Frontier Safeguards** card.
3. Click **Start application** and follow the prompts.

Check which offering you use first. Amazon Bedrock customers get access to Enterprise Frontier Safeguards (in beta) through AWS, and Claude Models on Google Cloud (Google managed) customers get it through their Anthropic account team.